Every night a script on Olga's machine runs Claude Code with the `-p` flag to summarize test failures. In an interactive session the same prompt gives her a link to a web page, but the scripted run never does.

The link is a Claude Code artifact, a live page that Claude Code publishes to a private URL on claude.ai. Nothing is wrong with her prompt. Artifacts are off by default when you run Claude Code with `-p` from your own terminal or scripts.

The same default applies in the Agent SDK, the GitHub Action, and MCP-server contexts, so moving the job to one of those doesn't change the outcome. Artifacts are also off by default when the `CLAUDE_CODE_DISABLE_NONESSENTIAL_TRAFFIC` variable is set. To get her link, Olga can ask from an interactive CLI session where that variable isn't set.